A general counsel at a hotel group wants the answer first and the reasoning after it. Her question is whether an AI tool that drafts replies to guests means rewriting the company's AI policy.

Describing the tool to `/ai-governance-legal:policy-monitor`, a skill in the AI Governance plugin in the anthropics/claude-for-legal repository, runs direct query mode. The output is titled "AI Policy Check" and opens with a bottom line: POLICY UPDATE REQUIRED, ADVISABLE or NO UPDATE NEEDED. Sections follow on what's covered, what's missing, what conflicts, the use case registry and timing.

Each missing item has three parts. It quotes the current policy, or says "Silent" when the policy says nothing. It explains why the gap matters for a legal, reputational or expectation reason. It then gives suggested language for a named section of the policy, as a draft for the lawyer to review.